`limit` is an optional query parameter of List Agent Versions (`GET /v1/agents/{agent_id}/versions`), the beta Managed Agents endpoint of the Claude API that lists one agent's versions. It is a number in int32 format and sets the maximum results per page. The default is 20, and the highest allowed value is 100.

```
GET /v1/agents/{agent_id}/versions?limit=50
```